**How to Prepare the Legal Plugin for Claude for Contract Review**

The Legal plugin in the Claude marketplace reviews contracts against an organization's own negotiation playbook, so the playbook is the place to begin.

**Step 1: Write the playbook.** The playbook is configured in a local settings file. It defines three things: the organization's standard positions, its acceptable ranges and its escalation triggers.

**Step 2: Connect the team's tools.** Document management, chat and project tracking tools can be connected via MCP (Model Context Protocol). These connections give the plugin richer context to work from.

**Step 3: Run the review.** The command is:

```
/review-contract
```

It goes through the contract clause by clause and compares it with the configured playbook. The result carries GREEN/YELLOW/RED flags and specific redline suggestions, which are proposed edits to the contract's wording. The plugin's `review-contract` skill is described as flagging deviations, generating redlines and providing business impact analysis, and vendor or customer agreements are given as typical uses.

**Step 4: Have an attorney review the result.** The plugin's listing says that all outputs should be reviewed by licensed attorneys, and that covers the flags and redlines from Step 3.

The same configurability extends past contracts. NDA triage, compliance workflows, legal briefings and templated responses are also automated by the plugin, and all of them can be set to the organization's playbook and risk tolerances.